**Server-level deny rule for Claude Code Remote**

A server-level deny rule turns off all of Claude Code Remote, the MCP server Anthropic's control plane attaches to Claude Code cloud sessions, including tools it gains later. The control plane registers it under one of three names according to how the session was created, and Claude Code matches rule names exactly, case included. Write one rule per name:

```json
{
  "permissions": {
    "deny": [
      "mcp__Claude_Code_Remote",
      "mcp__claude-code-remote",
      "mcp__bf7c680d-5fdc-5ef4-b4a0-abadb619bf0a"
    ]
  }
}
```

This applies to self-hosted environments, in public beta on Team and Enterprise plans.